Handing a theatre box-office assistant over to a new maintainer, Dmitri Volkov gets two questions: how to hear about changes to the experimental Claude feature it relies on, and whom to contact if the live service breaks.

The feature is a Claude API beta, enabled with the `anthropic-beta` header. Betas may have breaking changes with notice, may be deprecated or removed, may have different rate limits or pricing, and may not be available in all regions. Updates to beta features appear in the Claude Platform release notes, so that is what the maintainer should follow.

The second question has a different answer. For help with a production issue, such as ticket buyers getting failed replies, the contact is support at https://support.claude.com/. Dmitri's handover note lists the release notes under updates and the support address under incidents.